**Approve again: the repair for customers with no refresh token**

"Approve again" in Linked billing (beta) means repeating the original approval with the customer's existing user profile and no unlinking. It repairs customers without a refresh token after the app's earlier default workspace, where customer-token requests run, is archived too soon. Their access token stops working within a few minutes of the archive, yet they stay linked after a new default workspace is chosen. Customers who had a refresh token need a different repair: they must link again.